Claude for Financial Advisors lets advisors connect Claude to the systems they depend on: custodians, portfolio platforms, CRMs (customer relationship management systems) and planning tools. Along with these connections, Anthropic's offering includes new skills that are tailored to the daily work of a financial advisor.